The agentic-coding benchmark that Anthropic runs internally measures how well Claude models complete work in code repositories and what that work costs. It holds 370 repository tasks, and each repository's own tests decide whether an attempt passed. For the API figures, Anthropic used a plain API agent and capped output at 128,000 tokens. The unit of cost is the attempt, meaning one try at one task, so a dollar figure from this benchmark is not a cost per solved task.